Setting the forward proxy's address for the tunnel client is the fix when `doctor`, the command that shows how a Claude Enterprise MCP tunnel client connects to Anthropic, lists a `relay.anthropic.com` hostname with no `path` line naming the proxy. Helm installs put the address under `tunnel.client.extraEnv`. Also delete any `NO_PROXY` entry that matches the hostname. Apply the change to the stack, and only then run `doctor` again.